**Recipe: Draining a Busy Hour from the Compliance API Activity Feed**

**Problem.** A window-polling job, which reads the Activity Feed one time range at a time, meets an hour that may not fit on one page.

**Solution.** Request the hour with the largest page allowed, 5,000 activities, and keep `created_at.lt` at least 1 minute in the past so the whole window is already queryable. If the response contains `has_more: true`, repeat the cURL call with `after_id` added. Here `$LAST_ID` holds the `last_id` of the previous response:

```bash
curl --fail-with-body -sS -G \
  "https://api.anthropic.com/v1/compliance/activities" \
  -H "x-api-key: $ANTHROPIC_COMPLIANCE_ACCESS_KEY" \
  -H "anthropic-version: 2026-10-21" \
  --data-urlencode "created_at.gte=2026-04-20T07:00:00Z" \
  --data-urlencode "created_at.lt=2026-04-20T08:00:00Z" \
  --data-urlencode "limit=5000" \
  --data-urlencode "after_id=$LAST_ID"
```

The first call of the hour is this command without the `after_id` line. Continue until a response reports `has_more` as `false`.

**Alternative.** Choose a smaller time window, for example four quarter-hours in place of one hour. A higher `limit` is not available, because 5,000 is the ceiling for window polling and for cursor-driven reads alike.

**Discussion.** Treat cursor values as opaque strings. Copy the value from one response into the next request, and write no code that parses it.

Every page and every smaller window costs a request. The Compliance API allows 600 requests per minute for each parent organization, and that single allowance covers all keys, all linked organizations and all `/v1/compliance/*` endpoints. A fast paging loop therefore draws on the same allowance as other Compliance API jobs under the parent. Calls to the remote session endpoints face a second request budget in addition; the local session endpoints have no such second budget.